# Four trust decisions in an MCP tunnel

An MCP tunnel on Claude Platform involves several separate checks, each with its own setting or credential. The feature is in research preview, and access has to be requested.

**Who may manage the tunnel.** Management calls go to the Tunnels REST API at `/v1/tunnels`, which creates, lists and archives tunnels, registers CA certificates, and reveals or rotates the tunnel token. The caller presents an access token obtained through Workload Identity Federation (WIF) with the `workspace:manage_tunnels` scope. No endpoint accepts an Admin API key. This token is specific to Claude Platform, because a tunnel in Claude Enterprise uses tunnel credentials of its own.

**Which certificate the proxy may present.** During inner TLS, the tunnel proxy shows a server certificate. A CA registered with the tunnel must have signed it directly, so a chain that passes through an intermediate does not qualify. The certificate's `AuthorityKeyIdentifier` extension has to be present and equal the CA's `SubjectKeyIdentifier`.

**Which addresses the proxy may reach.** `upstream.allowed_ips` lists the IPv4 CIDR ranges or single addresses that the proxy can connect to, and it defaults to the RFC1918 private ranges. `upstream.disable_ip_validation`, `false` by default, removes the check completely when enabled. The two fields are mutually exclusive.

**Which upstream certificates the proxy believes.** A route to an `https://` MCP server needs a trust anchor. `upstream.tls.ca_file` supplies a CA bundle and is empty by default, while `upstream.tls.include_system_cas` adds the system bundle and defaults to `false`. At least one of them must be set, or the proxy has nothing to validate the upstream certificate against.